**When a custom plugin marketplace looked stale in Claude Desktop**

Someone who refreshed a custom plugin marketplace in an earlier Claude Desktop build could be told the refresh succeeded even though the sync had not yet run. Adding the same marketplace a second time did not help either, because its contents were not reloaded. The 2026-07-21 release, v1.24012.0, fixed both behaviors. For people who wanted their custom marketplaces to stay current on their own, that release also introduced an option to keep custom plugin marketplaces up to date automatically.